**`private_key_pem` and `certificate_pem`**

These two fields make up the `oidc.client_assertion` block in the Claude apps gateway's `gateway.yaml`, used with `private_key_jwt` on v2.1.284 or later. Each holds PEM contents, not a file path, so load mounted files with `${file:/path}`:

```yaml
client_assertion:
  private_key_pem: ${file:/etc/gateway/idp-client.key}
  certificate_pem: ${file:/etc/gateway/idp-client.crt}
```

The gateway refuses to start unless `certificate_pem` is a single PEM certificate, without the rest of its chain, whose public key matches `private_key_pem`.